Leaving Azure-hosted Foundry for Anthropic-hosted Foundry or either Google Cloud offering costs nothing in model coverage for application-requested summaries. Any of the seven models that Microsoft Foundry (hosted on Azure) lists for on-demand compaction, such as Claude Opus 4.8 or Claude Sonnet 5.5, is also among the 17 listed on Microsoft Foundry (hosted on Anthropic) and on Claude Models on Google Cloud, Anthropic managed or Google managed. The reverse move is not guaranteed, since ten of the 17 lack an Azure-hosted listing for this Messages API beta.